An administrator who wants a record of Claude Desktop's configuration requests to a Claude apps gateway can find it in the gateway's audit log. Each request Claude Desktop makes to `/user/bootstrap`, an opt-in endpoint available when the gateway server runs Claude Code v2.1.203 or later, is logged. The names to search for are `desktop_bootstrap.serve` and `desktop_bootstrap.denied`, and every such request appears as one or the other.